**URLs as values and a friendly sign-off line: parsing rules for cited extraction?**

*I have the lines rebuilt from a Claude API response with citations, prompted as one "field: value" per line. `split(":")` wrecks `website: https://example.com`.*

Split at the first colon only, then trim spaces from both the name and the value. Two kinds of line get dropped: those with no colon, and those whose name isn't a field you asked for, such as a closing note. In Python, where each item of `lines` holds a line's text and citations:

```python
wanted = {"company", "website"}
fields = {}
for line in lines:
    if ":" not in line["text"]:
        continue
    name, value = line["text"].split(":", 1)
    name, value = name.strip(), value.strip()
    if name in wanted:
        fields[name] = {"value": value, "citations": line["citations"]}
```

Afterwards, check that each wanted field has a value and at least one citation.